**Q: We run several workers against the example S3 session store from the Claude Agent SDK (TypeScript). Sometimes a loaded transcript comes back in the wrong order, and long sessions load slowly. What's going on?**

Both symptoms trace to part files. The reference S3 `SessionStore` adapter writes a new part file on each `append()`, and `load()` lists, sorts and concatenates them. The ordering comes from the client-side wall clock. If several writer instances have clock skew above 1 second, `load()` may return entries out of order. Keep the clocks synchronized with NTP, or allow only a single writer per session.

As for speed, `load()` paginates correctly once a session has more than 1000 part files, but latency grows linearly. For sessions that long, consider compacting the parts periodically.